`active` isn't a permanent value for the `data_retention_exemption` status on a Claude API user profile. It reflects Anthropic's approval of an end customer (a platform's customer) for zero data retention (ZDR), and Anthropic is able to withdraw that approval. Once the status shows anything else, the platform returns that end customer's requests to the workspace with 30-day retention. Because a request sent through the wrong workspace produces no error, the platform has to check the status on a schedule to notice the change.